# How to write a running result for a slow tool (Claude Messages API)

A running result is a `tool_result` block with `status: "running"`. It answers a slow tool call at once so that Claude can keep working, and the output follows later in another `tool_result` block for the same call, known as a late result. This async tools feature needs no beta header of its own, but `tools` must include the wait tool (`"type": "wait_20261101"`, `"name": "wait"`).

**1. Decide for this call.** Tool definitions have no async marker. Your code can treat every call of a slow tool as running, switch to running only when a few seconds pass without an outcome, or follow a tool input that you define and Claude sets, such as `run_in_background`.

**2. Set the status on the first result.** If the first result omits `status`, the call is over regardless of the wording, and late results for it aren't accepted.

**3. State that the work is in progress and identify it.**

```json
{
  "type": "tool_result",
  "tool_use_id": "toolu_01",
  "status": "running",
  "content": "The tests are still running. Job ID: job-17."
}
```

Claude needs the job ID when another of your tools takes one, for example a tool that cancels the job.

**4. Leave out everything else.** A first result that reads like an outcome can make Claude regard the call as done, so keep it brief. Text from sources that you don't control doesn't belong in it.

**5. Deliver the output late, with the ID again.** When several calls run together, the repeated ID can help Claude match output to call.

```json
{
  "type": "tool_result",
  "tool_use_id": "toolu_01",
  "content": "Job job-17 finished: 1 test failed."
}
```